Lena, a consultant on a Claude Pro plan, has a heavy week ahead: drafting client reports with Claude and running several visual planning sessions on a shared board. She assumes the board work is counted separately from her other use of Claude and plans her week around that.

The assumption is wrong. Claude Whiteboards counts toward your plan's usage limits, like the rest of your work with Claude. Lena's whiteboard sessions and her report drafting both count toward her Pro plan's limits, so she needs to plan for the two together.

Claude Whiteboards is the shared board where Claude organizes what you say, type, or sketch into diagrams, flows, and groups. It is available in beta on Pro, Max, Ultra, Team, and Enterprise plans, and whiteboard work counts toward usage limits on each of them.